**`useStockContours`, `isReverted` and operation order in Fusion CAM**

`useStockContours` figures in a workaround in the Claude for Manufacturing plugin's CAD adapter reference. In Fusion CAM, a stock-contour slot cannot be cleared once set, and the setup's virtual stock cannot be selected as a boundary. The options are to sketch a circle for the boundary or to set:

```
useStockContours = false
```

The reference also notes that `isReverted` is the only control over chain side, and that operations cannot be reordered through the API, so they are created in order.